Three maintenance requests in a property-management tool await a manager's approval. The manager approves one, the thread starts running, and the interface clears all three. Two requests were never answered.

In Claude Managed Agents (beta) with async tools, a thread in `requires_action` is idle because calls wait on the developer. It moves to `running` when the last waiting call is answered, but other input can do this sooner. One answer can move it even while other calls wait. So can an accepted message, a message from inside the session, or an update that removes a waiting call's tool.

The thread can then go idle again with no response from the agent. The tool shouldn't read `running` as proof that everything was answered. At the next `requires_action`, `stop_reason.event_ids` names the calls waiting at that moment.